**Q: What's inside Meeting Memory by Grain? Names, please.**

Six components are included in the Meeting Memory by Grain plugin, as shown on its Claude marketplace listing:

- follow-up, which drafts sendable work product from Grain meetings
- heads-up, which gives the user a heads-up from meeting history without being asked about meetings
- prep-me, which prepares the user for an upcoming conversation
- what-did-we-say, which answers from the meeting record with cited evidence
- what-do-i-owe, which recovers open commitments
- where-things-stand, which reconstructs current state from meetings over time

All six names are lowercase and hyphenated, and each component draws on Grain meetings.